An outdated figure can survive a slide update in spots that are easy to overlook: a footnote, a source line, some small print, a table cell, a data label or an axis label on a chart. The data behind a chart's bars holds numbers too, and so can speaker notes, which matter if the user cares about those. Together with ordinary text boxes, these are the locations that deck-refresh, a skill in Anthropic's pitch-agent plugin, directs Claude to search when updating a deck's values.